The `/maker-setup` command of the cwc-makers plugin (anthropics/claude-plugins-official) ends with a third step that applies once onboarding of the Cardputer-Adv is done. Claude is told to explain to the user how to launch Claude Buddy, which the command has just installed, and then to ask what they want to build next. For iterating on apps from there, the command points to the `cardputer-buddy` skill in the same plugin.